Rafael wrote a Model Context Protocol (MCP) client for a research lab's batch analyses. It starts a job, makes one call that sits waiting until the answer is ready, and has a screen listing all running jobs. He is moving it to MCP specification revision 2026-07-28 and needs to know which calls survive.

In that revision, tasks became the official extension `io.modelcontextprotocol/tasks`, and the extension was redesigned (SEP-2663). The blocking `tasks/result` method was replaced by polling with `tasks/get`. A new method, `tasks/update`, carries input from the client to the server. `tasks/list` was removed. Rafael swaps his waiting call for a loop that polls `tasks/get`, uses `tasks/update` when he needs to send the server input, and drops his `tasks/list` call. His client must also declare the extension in the request's capabilities to receive task handles.